**Q: A connector in my Claude API agent re-lists its tools mid-chat, and sometimes a tool's schema changes under the same name. Can't I just rename the tool and carry on?**

You can, but it seldom pays off. With preserved thinking (on Claude Haiku 5.5 and Claude Fable 5.2, for example), the `tools` set is part of what each thinking block's signature records, so changing it invalidates earlier reasoning. A same-name definition change and a re-listing connector both lack a natural append-only form, meaning a way to make the change without altering anything already sent, unless you use the `inline-tools-2026-09-15` beta. A rename-and-withdraw form does exist, though it is rarely worth the effort. Confirm that the beta is available on your platform, and otherwise measure what the change costs you.